**Model gateway terms in self-hosted Claude Managed Agents**

A model gateway passes the model calls of a self-hosted Claude Managed Agents server on to a provider, and the terms for those calls depend on that provider. For example, if the gateway sends calls to Amazon Bedrock, your organization's agreement with that cloud provider applies. Separately, some models have their own data retention requirement, which applies wherever those models are offered.